A tech lead staffing a CrowdStrike Falcon project had a Python engineer, a Go engineer and a front-end developer who preferred Vue. Before letting Claude write code for the app, she wanted to know which languages and frameworks the output would use, so that her team could maintain it.

With the CrowdStrike Falcon Foundry plugin, Claude produces three kinds of code. Falcon Fusion SOAR workflows are created in YAML. Serverless functions are written in Go or Python, so either backend engineer could read them. UI pages are built in React or Vue using the Falcon Shoelace design system, which covers her front-end developer's preference. She gets these pieces by describing the app she wants in a natural language prompt, including the workflows, functions and pages it needs.